**Q: My direct test call to the company LLM gateway returns 401. Nobody told me what type of key I have for Claude Code, so I picked a variable. Now what?**

A `401` on that test request means the gateway rejected the credential. Since you guessed, switch to the other variable and re-export it: move from `ANTHROPIC_AUTH_TOKEN` to `ANTHROPIC_API_KEY`, or the reverse. In Bash or Zsh, for example:

```bash
export ANTHROPIC_API_KEY=sk-gateway-key
```

Make the test's header match the variable when you retry. `ANTHROPIC_AUTH_TOKEN` goes with `Authorization: Bearer $ANTHROPIC_AUTH_TOKEN`, while `ANTHROPIC_API_KEY` goes with `x-api-key: $ANTHROPIC_API_KEY`.